The Vaisala Xweather plugin in the Claude marketplace has four forecast tools, each named with `xweather_get_forecast_`. They are `xweather_get_forecast_weather`, `xweather_get_forecast_airquality`, `xweather_get_forecast_hail_threats` and `xweather_get_forecast_precipitation_timing`. Their names point to general weather, air quality, hail threats and the timing of precipitation as the subjects that the plugin covers looking ahead.